**My RNA-seq analysis in Claude Science finally works. How do I package it so labmates can rerun it?**

Turn it into a skill, which needs a Team or Enterprise plan to share.

1. In the chat where you ran the analysis, ask Claude:

```
Package this RNA-seq pipeline as a .skill file for my lab. Include the scripts, package versions, and quality control thresholds. Leave out data and keys.
```

2. Select **Save skill** on the `.skill` file that Claude sends.
3. Start a new chat and test the skill on a dataset you know well.
4. Go to your skills (https://claude.ai/customize/skills/yours), open the skill's menu, select **Share**, and add your teammates.

Teammates who turn the skill on can ask Claude to run it, and they receive your updates.